A motor vehicle agency ran a small trial of an AI coding tool, and its chief technology officer now has two questions. Which kinds of work suit the tool, and how does a trial grow into wider use?

Anthropic's webinar "Claude Code for State and Local Governments" lists both topics among what attendees will learn. It places Claude Code, Anthropic's agentic coding tool, in four areas of state and local engineering right now: legacy comprehension and documentation, test generation, safe targeted changes, and new-service delivery.

On the second question, the webinar covers how terminal-based, repo-local deployment can help agencies scale beyond pilots. That phrase refers to how Claude Code operates: it runs in the developer's terminal and works directly on the repository at hand. The session also covers how to get started, and it is available on demand.